**How to Make a First Edit with the Eddie AI Plugin for Claude**

Eddie AI is a video editing plugin in the Claude marketplace. These steps follow the workflow that its listing describes.

1. **Check the allowance.** According to the listing, a new Eddie account receives 500 free credits, which amounts to about two hours of imported footage.

2. **Upload the footage.** The footage goes to Eddie.

3. **Share the project.** Give Claude the link to the Eddie project.

4. **Ask for what you need.** The listing offers three sample requests. One searches the interviews: "Find every answer about pricing." Another sets a length and an opening: "Make a 90-second story that opens on the strongest line." The third asks for a different format: "Cut a vertical version with captions."

5. **Let Claude and Eddie do their parts.** Reading the transcripts and checking the shots falls to Claude, while building the edit falls to Eddie.

6. **Choose an output.** To keep working in an editing application, export the timeline, which is the edit's sequence of clips, to Premiere, DaVinci Resolve or Final Cut Pro. To get a video file instead, render an MP4.